A dashboard at a nonprofit charts staff conversations with Claude by app, and its code treats any label beginning with `office_agents` as Microsoft Office. The fundraising team works entirely in Google Slides, so the chart is wrong.

In the Compliance API for Claude Enterprise organizations, the Claude add-ins for Google Docs, Google Sheets, and Google Slides produce local sessions, returned from `/v1/compliance/apps/sessions/local`. Their coverage is in beta. The `product_surface` field shares its prefix with Claude for Microsoft 365, so the code has to compare the whole value, as this Python set allows:

```python
GOOGLE_ADD_INS = {
    "office_agents/google_docs",
    "office_agents/google_sheets",
    "office_agents/google_slides",
}
```

When the value is only `office_agents`, the app is unidentified: the session may come from a Google add-in or from Claude for Microsoft 365. The dashboard should count it as an unspecified office app.